**Which transcript entry a Claude Code response event points to**

Claude Code writes a separate transcript entry for each content block of an API response, so one response can span several entries. A `claude_code.assistant_response` OpenTelemetry event for a text reply references the final one, from which the following turn's `parentUuid` chains. An event for a message sent with a tool, marked by `tool_use_id` in v2.1.332 or later, references the entry containing that tool call. Joins against the transcript can break on any release because its format is internal. The reference is stored in `message.uuid`.